Two tickets sit on the board of a meal-kit delivery company, both titled "Connect recipe cards to Claude on Amazon Bedrock." One mentions `bedrock-mantle`, the other mentions `InvokeModel`, and the PHP developer is about to close one as a duplicate.

They describe different integrations, and the Anthropic PHP SDK gives each its own class:

| Amazon Bedrock integration | PHP class |
| --- | --- |
| `bedrock-mantle` | `Anthropic\Bedrock\MantleClient` |
| `bedrock-runtime` (the `InvokeModel` API) | `Anthropic\Bedrock\Client` |

The ticket that mentions `InvokeModel` belongs to `bedrock-runtime`, so it calls for `Anthropic\Bedrock\Client`, obtained with `::fromEnvironment()` or `::withCredentials()`. The other ticket calls for `new MantleClient(awsRegion: ...)`. Before writing code, the developer asks the team which of the two Bedrock routes the recipe cards are meant to use.